Volunteers at a food bank want a Go program that asks Claude for meal ideas based on donated items. The person writing it has a client ready and needs the actual call that sends a question, plus the right way to deal with failure.

In the Claude API Go SDK, a basic message request is `client.Messages.New`. It takes a context and an `anthropic.MessageNewParams` value, and it returns two results, the response and an error:

```go
response, err := client.Messages.New(context.Background(), anthropic.MessageNewParams{
    Model:     "claude-opus-5-6",
    MaxTokens: 16000,
    Messages: []anthropic.MessageParam{
        anthropic.NewUserMessage(anthropic.NewTextBlock("Suggest a meal using lentils and canned tomatoes.")),
    },
})
if err != nil {
    log.Fatal(err)
}
```

The basic pattern checks `err` straight after the call and stops with `log.Fatal(err)`. Only past that check does the program touch `response`, whose `Content` field holds the reply from Claude Opus 5.6.